`message_delta` fields replace rather than merge in the streaming accumulators of Anthropic's Python SDK, as the CLAUDE.md guide in anthropics/anthropic-sdk-python explains. Whenever such a field is present, even as the empty list `[]`, it replaces the value in the snapshot that the accumulator is building. The guard must therefore be `is not None`, not a truthiness check. A `signature_delta` also replaces.